**Q: I'm writing a switch statement for why a Claude Messages API response ended. What's the full list, and can the value be empty?**

The field is `stop_reason`, which gives the reason the response stopped. It has eight possible values:

- `end_turn`
- `max_tokens`
- `stop_sequence`
- `tool_use`
- `pause_turn`
- `refusal`
- `model_context_window_exceeded`
- `schema_enforcement_failed`

It is null in just one place, the `message_start` event of a streaming response, so only streaming code needs a null case. Several values call for action from you. After `pause_turn`, send the response back as-is in another request to continue. After `schema_enforcement_failed`, discard the response and don't run its tool calls.